When his company announces an AI rollout for sales, legal and finance, an engineering manager asks whether his developers will have to switch to the new tool. They are midway through migrating legacy code.

Anthropic's guide to deploying Claude across an organization says Claude Cowork, its product for knowledge work, does not try to replace Claude Code. Claude Code is the full development environment for engineers, and the guide recommends it for writing, testing or shipping software.

It provides direct codebase access, plan and code modes, visual diffs, git integration, and local or remote environments. Migrating legacy code is one of the guide's listed examples for Claude Code, along with shipping a feature across a multi-service codebase with tests and building a web application. The manager's team can stay in Claude Code while colleagues who produce documents, decks and spreadsheets use Cowork.